Panther, the cloud security monitoring platform, works with Anthropic and AWS to give its customers several capabilities, according to Anthropic's case study. Customers can create trusted, tailored security alerts with low latency, and they can normalize and centralize their logs in a security data lake. AI analysis helps them identify and prioritize critical security signals. Panther also enables them to decrease the mean time to resolution for security incidents.